Acting as a newcomer is the setup for trying your connector's sign-up with Claude, currently in beta, on a test server. Once your changes are deployed there, open a browser with no session in your product. Choose a Claude account whose email address the test server has no account for. Finally, confirm that this same Claude account appears on the test app's **Test users** list.